**The scoped deny rule `Bash(rm *)`**

`disallowed_tools=["Bash(rm *)"]` is a scoped deny rule in the Python Claude Agent SDK, which is a tool name followed by a pattern. It leaves the `Bash` tool available and denies calls that match `rm *` as written. The denial holds in every permission mode, `bypassPermissions` included. Matching is against the command as written, so `/bin/rm` isn't matched. That call, like other `Bash` calls outside the pattern, falls through to the permission mode. In TypeScript:

```typescript
const options = {
  disallowedTools: ["Bash(rm *)"]
};
```